A user who uploads a contacts file to the TRES Finance address book needs to know how many rows went through and which did not. Once every mutation has finished, the user gets a count of contacts whose names were set, a count of contacts whose tags were set, and a list of failures giving the address and the error message for each. That report is the final step of `tres-import-contacts`, a skill in the TRES Finance plugin for Claude Code.